Before detailed design begins on a Claude Cowork plugin, the user gets to confirm or adjust the list of components to be built. The plan is shown as a table giving each Component, its Count and its Purpose. Types left out of the plugin still get a row, such as `| Agents | 0 | Not needed |`. The result is a confirmed list of components to create. This requirement comes from Phase 2 of create-cowork-plugin, a skill in Anthropic's knowledge-work-plugins repository.